**Q: Reviewing the Claude Code VS Code extension: which port does its local server use, can I pin it, and why no TLS?**

The extension's `ide` MCP server, which the Claude Code CLI uses to connect to VS Code, binds to `127.0.0.1` on a random port in the range 10000–65535. The port is not configurable, so you can't pin it.

The transport is unencrypted `ws://`. TLS would not add protection here: the socket is loopback-only, and any process that could capture the traffic can also read the server's auth token from its lock file. Connections are authenticated with that token, which the CLI must present.